Attaching a customer-managed key (CMEK) to a Claude Platform workspace is permanent, so replacing the key takes a new workspace. You create that workspace with the new key and move your traffic to it. A CMEK is a key held in your own key management service that Anthropic uses to encrypt your data, available through Enterprise Frontier Safeguards (beta) or Enterprise Data Controls.